# Threads and their agents in a Managed Agents session

In the Claude API's beta Managed Agents endpoints, a session thread is an execution thread within a session. Every session has exactly one primary thread and may have any number of child threads, including none. The structure can be rebuilt from `parent_thread_id`, which names the thread that spawned a given thread. The primary thread has no parent, so its value is null.

A second field records a different kind of origin. When a workflow run created the thread, `workflow_run_id` holds that run's identifier. For all other threads it is `null`.

Each thread also carries an `agent` field, the resolved agent definition. It is a snapshot captured when the thread was created, and its `type` takes one of three values.

The value `"agent"` marks a resolved agent definition that has an `id` and a `version`.

The value `"advisor"` marks a platform advisor roster entry. An advisor is a model that the session's primary thread may consult in the middle of a turn, and the entry's `model` string gives the advisor model id.

The value `"inline"` marks an agent with no Agent resource behind it. Such an agent is defined in place, either in a workflow run's plan or at the moment a session thread is spawned, and it is not saved. It therefore has neither `id` nor `version`. Its `name` comes from its definition or is assigned by the server, and its `execution_identity` is the session's execution principal.